**Q: I assume time saved was the main win from CLAFTS for Jared Sires. Was it?**

The time savings were substantial, but accuracy was the change he cared about most. CLAFTS (Claude Drafts) is the Gmail application Sires built at Anthropic to draft customer replies with the Claude API. He estimated that it saved him two to three hours a day, and Anthropic's June 5, 2026 article also gives the figure as 10-15 hours per week. Because current product details are pulled from documentation on every draft, customers receive answers tied to whatever shipped most recently rather than to whatever Sires happened to remember. "After CLAFTS, I was actually able to do more of what I wanted to do, which is sales," he said.